An operations lead at a small agency has signed a new client and taken on a new supplier, and she wonders which of the resulting records Claude could add to her accounting system, Rillet. The Rillet plugin in the Claude marketplace lists its tools, the named actions that Claude can call, and twelve of those shown create something. For the client side, there are `create_a_customer`, `create_a_contract`, `create_an_invoice`, `create_an_invoice_payment` and `create_a_credit_memo`. For the supplier side, the list has `create_a_vendor`, `create_a_bill`, `create_a_bill_payment` and `create_a_vendor_credit`. The remaining three are `create_a_product`, `create_field` and `create_field_value`. Her two new relationships match `create_a_customer` and `create_a_vendor`, and the plugin's write access is what lets Claude take such actions directly in the books.